A weekly report at an API-testing company claims that 100% of customers are in Anthropic's `cyber` program, which nobody believes. The script behind it retrieves each customer's user profile (the Claude Platform record for one end customer) and counts those whose `programs` field contains a `cyber` key.

The count is meaningless, because every user profile has every key in `programs`. What differs between customers is the value. It can be `null`, meaning Anthropic has no status to report, or an object with a `status`:

- `active`: the program applies to the user profile.
- `pending` or `rejected`: the other possible values, used when it doesn't apply.

The script should count a customer only when the value under `cyber` is an object and its `status` equals `active`. The same test works for other keys, such as `efs` (Enterprise Frontier Safeguards).